**Paging through Sentry list results**

Fetching the next page from a Sentry list endpoint, such as `GET /api/0/organizations/{org}/issues/`, means requesting the URL marked `rel="next"` exactly as it was returned. Building a `cursor` value by hand is what the sentry-api skill in Anthropic's claude-tag-plugins repository warns against. Sentry paginates with cursors, and all of its list endpoints supply that URL in the `Link` response header.